**My MCP tool runs as a long task and halfway through it needs something from the user. Is there a defined way for the server to say so?**

Yes. In the Model Context Protocol proposal SEP-2322 (Multi Round-Trip Requests, created 2026-02-03, Final status), the persistent tool workflow is built on MCP Tasks. A Task carries a status, and the server sets that status to `input_required` to signal that more information is needed before it can finish processing.

One caution applies: SEP-2322 is preserved as a historical record of the design as it was accepted. Protocol changes made after finalization are not reflected in it, so the current MCP specification and its changelog are authoritative wherever they differ.